A Security posture attestation can end automatically when the check result, or the control's current value, no longer matches what the attestation was saved against. No setting has to change for this to happen, since Anthropic rewording the current value is one possible cause. In Anthropic's Compliance API, the Activity Feed record of such an ending is an `org_security_control_attestation_updated` activity with `action` `lapsed`, which may arrive after the cause. Whichever value ended (`completed`, `accepted_risk`, or `control_failed`) appears in `status`.